**Letting `curl` reach two specific hosts**

Mei's release team asks Claude in Slack to run `curl` against a public status endpoint and a package mirror. Both requests are blocked, so engineers have been running the commands on their laptops and pasting the output into the thread.

Claude Tag channel sessions deny outbound network access by default, and Agent Proxy blocks any host that nothing allows. For specific hosts that a command such as `curl` calls through Agent Proxy, an admin adds each one as a domain that applies to the channel. One way is to open the page of a bundle, a grouping of access, that applies to the channel and use **Add > Domain** once per host. Mei then tests in a new thread.

Her team also wants Claude to call a service that needs a credential. A credential-bearing service belongs in a connector instead of a domain entry.